**Questions and Answers on the Zoom Meeting SDK Preflight Checklist**

*When is the checklist used?*
The Meeting SDK 5-Minute Preflight Runbook is meant for the moment before deep debugging, as a quick way to catch high-frequency Zoom Meeting SDK failures. It lives at `skills/meeting-sdk/RUNBOOK.md` in the partner-built Zoom plugin of Anthropic's knowledge-work-plugins repository.

*Must a skill include such a file?*
No. The runbook calls itself an operational convention that is recommended but not required. `SKILL.md` is the standard entrypoint for an agent skill.

*Why might a join fail almost at once?*
The runbook's decision tree gives two causes: the signature has expired, or its payload does not match. The fields to compare are `meetingNumber` and `role`, which must be the same in the signature payload and in the join request.

*What makes a join payload clean?*
It contains only valid values, it has no undefined optional fields, and its meeting number is normalized as a digits string. If rendering issues appear, the runbook advises a test with safer default view settings.

*What if the meeting loads only some of the time?*
For intermittent load issues the tree points to browser extension interference or cross-origin isolation. The runbook's browser prerequisites say to validate the cross-origin isolation setup (COOP/COEP) when advanced media features are in use and it is required.

*Which styling problems does it warn about?*
It names global CSS resets that break Zoom UI layouts, and overlays or z-index values that hide the meeting container.